**Q: Could something already enabled on our Claude Platform organization block us from getting Enterprise Frontier Safeguards?**

Yes, check two things. First, an organization with HIPAA readiness turned on can't get Enterprise Frontier Safeguards (EFS). Second, EFS can't be combined with some Anthropic access programs. The Cyber Verification Program is a confirmed exception: you can have it and EFS together.

For any other program, don't guess at compatibility. Give your Anthropic account team or Anthropic support a list of the programs that your organizations use. Keep in mind too that EFS is in beta and limited to eligible organizations, so an organization that Anthropic hasn't approved needs to apply first.